**Many of our sessions on self-hosted Claude Managed Agents are plain conversation and never touch the sandbox. Can we avoid starting one for them?**

Yes, set `scheduler.sandbox_claim` (`CMA_SCHEDULER__SANDBOX_CLAIM`) to `tool_call`. This setting determines when a worker is allowed to start a session's sandbox, and it has two values:

- `immediate`, the default, lets a worker start the sandbox as soon as the session is created. The first tool call then has the shortest wait.
- `tool_call` holds off until the session makes its first tool call that needs the sandbox. A session that never makes such a call uses no sandbox.

Stay on `immediate` when the speed of the first tool call matters most, and pick `tool_call` when unused sandboxes are the bigger concern.